# Questions and answers: views and downloads in the Compliance API activity feed

**Is there one activity type for every download?**
No. `GET /v1/compliance/activities` splits access by what was fetched, so several values belong in `activity_types[]`.

**How do the two plugin download types differ?**
`claude_plugin_archive_accessed` concerns a member-owned plugin: one of its version archives, made up of the member's own files, was downloaded. `claude_plugin_downloaded` concerns installing or updating: the archive of the version served to a member was fetched for the Claude desktop app, Claude Code, Claude in the browser, or a cloud session.

**When is `claude_plugin_downloaded` written?**
It is written for an explicit install, update or download (`user_action`), and for the fetch that creates the member's install record (`first_delivery`). A background sync of a distributed plugin can be that first delivery. So can the member's own first install, which then has both records.

**Which plugin fetches does it skip?**
It skips re-syncs, fetches that only show the files in the browser, and a client's later background delivery of a plugin that the member enabled in Claude, since `claude_plugin_enabled` already reports that case.

**What about Smart Reports, the aggregate usage analyses?**
Viewing or downloading the default rendering, where no member is identified, is `claude_insights_report_viewed`. The rendering that attributes findings to individuals is logged apart, as `claude_insights_report_attribution_viewed`.

**And content in Claude projects?**
Opening a project document is `claude_project_document_viewed`. Unsuccessful access attempts are `claude_project_document_access_failed` for documents and `claude_project_file_access_failed` for files.